Moving a Claude API workload from an Azure VM to Container Apps changes its managed identity token request. On the VM, it sent `Metadata: true` and `api-version=2018-02-01` to the Instance Metadata Service at `http://169.254.169.254/metadata/identity/oauth2/token`. On Container Apps, as on App Service and Functions, IMDS is unreachable. The request goes to the `IDENTITY_ENDPOINT` URL with `api-version=2019-08-01` and an `X-IDENTITY-HEADER` carrying the value of `IDENTITY_HEADER`. On either platform, picking among multiple user-assigned identities takes the parameter `client_id=<IDENTITY_CLIENT_ID>`.